**Decision guide: does the Google BigQuery - Automations.app plugin fit your task?**

Four questions help decide whether Google BigQuery - Automations.app, a plugin in the Claude marketplace, matches the work in front of you.

**Do you need queries run automatically?** If so, this plugin is not a match for that part of the job, because it does not execute queries automatically. Its role lies in planning, review, cost estimation, metadata auditing and report building.

**What material can you supply?** The plugin works from schemas (descriptions of table structure), redacted exports (exported data with some content removed) or authorized metadata (descriptive information about data that it is permitted to use). Having one of these on hand gives it the kind of input its listing names.

**Is your task one it covers?** It fits if you want to plan or review reporting written in GoogleSQL, BigQuery's SQL dialect, or if you want an estimate of what a query will cost. A metadata audit is also in scope. For report building, the listing names reliable GA4 export, Search Console and ecommerce reports, where GA4 stands for Google Analytics 4. An analyst preparing a Search Console report, for instance, could share a schema and ask the plugin to review the planned GoogleSQL and estimate the query cost.

**Are you comfortable with vendor promotion in the output?** The plugin's Claude marketplace listing discloses this possibility directly: "Results may end with optional vendor promotion for Automations.app services." Anyone who passes the plugin's results along to colleagues can check the closing lines of each result for that promotional text.